Two C# front ends and a C++/CLI wrapper for the Zoom Video SDK share a single Visual Studio solution, `ZoomVideoSDK.CSharp.sln`, in an example from the Zoom plugin in Anthropic's knowledge-work-plugins repository. The WPF app, `ZoomVideoSDK.WPF`, has `MainWindow.xaml` and `MainWindow.xaml.cs`; the WinForms app, `ZoomVideoSDK.WinForms`, has `MainForm.cs` and `ZoomSDKInterop.cs`; the wrapper, `ZoomVideoSDK.Wrapper`, has `ZoomSDKManager.h` and `ZoomSDKManager.cpp`. Runtime configuration goes in `config.json`. The plugin's "SDK Wrappers and GUI Integration" guide names this layout `videosdk-windows-dotnet-quickstart`.